Midway through a cloud software contract, a commercial lawyer notices that the vendor's draft is governed by a different state's law than the one her team normally uses. She wonders whether the team's usual positions still hold.

The saas-msa-review skill, from the commercial-legal plugin in Anthropic's claude-for-legal repository, expects this question. The review applies the team's positions from `~/.claude/plugins/config/claude-for-legal/commercial-legal/CLAUDE.md`, and those positions assume the governing law recorded there. The skill therefore tells Claude to flag two situations: an agreement that picks a different governing law, and a deal that spans jurisdictions with statutory overrides, for example EU-based users or California consumers. The reason it gives is that "the analysis may not transfer as written." Her contract falls into the first situation and should be flagged.